Farm-supply cooperatives license a crop-advice chatbot that calls Claude on Amazon Bedrock. The builder worries that misuse at one cooperative could bring a safety enforcement action on the whole organization. User profiles address this by giving each end customer a `uprof_` ID that its requests carry.

Bedrock itself has no `/v1/user_profiles` endpoints. The builder creates one profile per cooperative in a Claude API organization, or in an organization on Claude Platform on AWS, and links the AWS account to that organization before sending an ID.

On Bedrock the ID travels as a top-level `user_profile_id` body field, where other platforms use the `anthropic-user-profile-id` header. Two cautions apply. Only some Bedrock models and endpoints take the field, and elsewhere it can return a 400. A successful Bedrock response also doesn't confirm that the ID matches a profile.